**Org-wide rollout of the security-guidance plugin: possible?**

*I administer Claude Code for our company. Editing settings in every repository would take ages, so is there a central switch?*

Yes. Administrators can enable the security-guidance plugin, which has Claude review its own code changes for vulnerabilities, across the whole organization by setting `enabledPlugins` in Claude Code's managed settings. The plugin's identifier is `security-guidance@claude-plugins-official`. The key name is the same one used at project level, where a checked-in `.claude/settings.json` lists the plugin under `enabledPlugins` for local sessions in a single repository. Use the project file when one team wants the plugin in its repository, and use managed settings when you want it enabled organization-wide.